**What one iteration of the tool runner does**

The tool runner in Anthropic's SDKs (beta) is an iterable, and the items it yields are Claude's messages. Every iteration includes a check for a tool use request from Claude. When there is one, the runner executes the tool, passes the result to Claude without any code from you, and yields the message that follows. In Java, given a `BetaToolRunner` named `runner`, the loop is an ordinary for-each:

```java
for (BetaMessage message : runner) {
    IO.println(message);
}
```